For ZDR (zero data retention), the memory tool on Claude Platform is classed as eligible, with one exception to check: restrictions apply to Covered Models. The tool lets Claude 4 and later models store and retrieve files across conversations. Storage for those files is client-side, kept on the developer's own infrastructure, so the developer is the one who controls data retention for them.